**Which notification tells me an MCP result changed?**

*I'm wiring up cache invalidation. Is there one change notification per method, including one for resource templates?*

Nearly, but resource templates share theirs. SEP-2549, the Model Context Protocol (MCP) proposal created 2026-04-09, described clients as learning about changes through server push notifications, mapped like this:

| Method | Notification |
| - | - |
| `tools/list` | `notifications/tools/list_changed` |
| `prompts/list` | `notifications/prompts/list_changed` |
| `resources/list` | `notifications/resources/list_changed` |
| `resources/templates/list` | `notifications/resources/list_changed` |
| `resources/read` | `notifications/resources/updated` |

So `notifications/resources/list_changed` covers both the resource list and the resource template list, while `resources/read` pairs with `notifications/resources/updated` instead. Because the SEP is a historical record, the current MCP specification is where to verify this mapping.